Ngozi runs a small bakery and has been looking at Anthropic's products to help her draft menus and supplier emails. She likes to read up on a company before she relies on it, so she spent an evening typing questions about how Anthropic handles privacy into a search engine and skimming forum threads where strangers offered conflicting opinions.

Anthropic has a dedicated place for this question: its Privacy Center. The Claude Help Center article titled "Where can I learn more about Anthropic's Privacy practices?" tells readers to visit the Privacy Center for more information about those practices. For Ngozi, the step is to leave the forum threads and open Anthropic's Privacy Center, because that is the resource Anthropic itself names for anyone who wants to learn more about its privacy practices.